**Q: Sometimes we invalidate gateway tokens earlier than the expiry our bootstrap endpoint announced. I figured Claude for Word would just keep sending the old token until the timer runs out. Is that right?**

No, it reacts to the rejection. When a Claude Office add-in (Excel, PowerPoint, Word, or Outlook) gets its LLM gateway configuration from a bootstrap endpoint, and the gateway rejects a request as unauthorized before the expiry declared in the bootstrap response, the add-in calls the bootstrap endpoint once. If the token that comes back differs from the one it had, the add-in retries the request. The retry is conditional on that change, so have your endpoint return the new token once the old one stops working.